**Should my endpoint check the encryption key before it answers Anthropic's webhook, or after? And with which credential?**

After. For both `external_key.failed` and `external_key.recovered` (organization webhooks, in beta on the Claude API), return `2xx` first. Then validate the customer-managed encryption key, using the event's `data.id` in the path:

```
POST /v1/organizations/external_keys/{external_key_id}/validate
```

Authenticate with an Admin API key or an access token that has the `org:admin` scope.

If the response's `status` is `failure`, read the `error` message. When it says to try again, do what it says and validate once more. Any other message calls for CMEK troubleshooting to find the fix. A `success` still leaves work to do, because validation tests one workspace at most, so check each workspace that uses the key.